A frontend developer who works in VS Code with the Claude Code extension presses a key combination she expects to reach Claude, and nothing happens, or something other than what she wanted happens. She suspects a broken install and is about to reinstall everything.

Checking for a key conflict comes first. A keyboard shortcut of the Claude Code VS Code extension can fail when the operating system or Claude Code itself already uses the same keys. Two cases illustrate both directions. On macOS Tahoe and later, the system's Game Overlay takes `Cmd+Esc` by default, so VS Code never receives it. Inside Claude Code, `Ctrl+J` adds a new line in the prompt box until it is unbound in `~/.claude/keybindings.json` (extension version 2.1.309 or later). The useful question is who already owns the keys: the operating system or Claude Code.